**Finding the case files in your bucket**

An engineer building an internal review dashboard for a language-tutoring app has connected his company's Google Cloud Storage bucket to a Claude workspace. His script looks for `review-cases/` at the top level of the bucket and finds nothing.

The path is missing its first folder. With customer-owned storage in Enterprise Frontier Safeguards (EFS), the beta Claude Platform offering that stores a workspace's Sealed Safety Data in your own cloud bucket, the files for Safety Cases go in a folder named after your Anthropic organization ID. Safety Cases are the cases that your own team reviews under EFS, because Anthropic Human Review is always off. Two example paths are:

```text
<organization ID>/review-cases/<id>.json
<organization ID>/review-responses/<case_id>.json
```

The dashboard should therefore prefix each path with the Anthropic organization ID, reading cases under `<organization ID>/review-cases/` and looking for responses under `<organization ID>/review-responses/`.